Gwen, the provider-contracting agent of the health insurer Curative, took about 20 million tokens to complete each contract, roughly a tenth of the original cost, according to Anthropic's article of November 10, 2026. Those efficiencies enable one of Curative's core strategies, which is signing smaller providers that larger networks have often overlooked. CEO Fred Turner described the effect this way: "The agent will happily give you the same level of attention whether you are a large hospital system or if you're a solo provider."